Halfway through setup, Oluwaseun hits a wall. He is an Owner on Claude for Enterprise, connecting GitHub so that the Claude Code analytics dashboard can show shipped pull requests. After he signs in to GitHub, the list offers the company's main organization but not the one that belongs to a recently acquired data team.

This happens at the last step of enabling contribution metrics, the public beta feature on Claude for Teams and Claude for Enterprise plans. In that step, which follows turning on the "GitHub analytics" toggle at claude.ai/admin-settings/claude-code, the Owner authenticates with GitHub and selects which GitHub organizations to include in the analysis. When a GitHub organization isn't listed, one of the owners of that GitHub organization must link it to the Claude organization. Oluwaseun therefore asks an owner of the data team's GitHub organization to make the link.